Three moderators of a classic car forum have argued for a week about which labels their new automated filter should use. One wants "rude", another wants "dangerous", and nobody can say which posts each label would cover. The developer who will build the filter on the Claude API is still waiting.

The order of work is backwards. For content moderation with Claude, examples come first and categories second:

1. Write posts that should be flagged and posts that should be left alone.
2. Add edge cases and challenging scenarios that a moderation system might find difficult, such as a harmless figure of speech that sounds violent, or a threat containing no explicit mention of violence.
3. Review the whole set and derive a well-defined list of moderation categories from it.

The moderators can then debate concrete posts, and the developer gets both test content and a category list.